Nothing in the body has been read at the moment a `.with_streaming_response` block opens in the Anthropic Python SDK; a method call triggers the read. To get the object that `messages.create()` normally returns, call `.parse()`. To fetch the body whole, call `.read()`, `.text()`, or `.json()`. These four are awaited on `AsyncAnthropic`, the async client.

```python
# client is an AsyncAnthropic() instance
async def main() -> None:
    async with client.messages.with_streaming_response.create(
        max_tokens=1024,
        messages=[{"role": "user", "content": "Hello, Claude"}],
        model="claude-opus-5-6",
    ) as response:
        message = await response.parse()
        print(message.content)
```